`anthropic.BetaSessionNewParamsResourceUnion` is the element type, in the Anthropic Go SDK's beta API, for resources mounted on a new Claude Managed Agents session. A slice of these elements mounts several codebases on one session. Every repository gets one `OfGitHubRepository` element with its own mount path and its own `AuthorizationToken` field.

```go
resources := []anthropic.BetaSessionNewParamsResourceUnion{
    {
        OfGitHubRepository: &anthropic.BetaManagedAgentsGitHubRepositoryResourceParams{
            URL:                "https://github.com/org/frontend",
            MountPath:          anthropic.String("/workspace/frontend"),
            AuthorizationToken: "ghp_your_github_token",
        },
    },
    {
        OfGitHubRepository: &anthropic.BetaManagedAgentsGitHubRepositoryResourceParams{
            URL:                "https://github.com/org/backend",
            MountPath:          anthropic.String("/workspace/backend"),
            AuthorizationToken: "ghp_your_github_token",
        },
    },
}
```